**Where a bike-shop assistant's extra tokens come from**

"Is my repair ready?" is only a few words, but a bicycle shop chain sees its assistant billed for far more tokens than customers and Claude visibly write. The assistant can look up work orders, parts and opening hours through the Claude API's tool use feature.

Three sources add billable tokens:

- The `tools` parameter of the request, which carries each tool's name, description and schema.
- `tool_use` content blocks, which appear in responses and also in requests.
- `tool_result` content blocks, which appear in requests.

A wordy description of the parts lookup is therefore paid for on each request that includes it, and a work-order result holding a long repair history is paid for when the app sends it to Claude. Beyond these three, the API adds a tool-enabling system prompt whose tokens are billed as well.